"Open my packing list and add hiking boots," types Wen, who is testing the travel MCP App that her team built. The list appears without errors, but the boots are missing, and Claude seems unaware that it can add anything.

The timing of her request is the cause. Adding an item is an app tool, which is a tool registered in a view (one rendered instance of the app's UI in Claude). When the first view opens in a conversation, Claude receives that view's tools with the user's next message. During the message that opens the app, Claude doesn't have them yet.

Wen should split the request. First she asks Claude to open the app and names the connector in that message. Then she asks for the hiking boots in a second message. App tools aren't available in every organization or conversation.